**Is there a plugin that brings Sourcegraph into Claude Code?**

Yes. The Claude plugin marketplace has a listing called Sourcegraph, which describes its purpose as using "Sourcegraph MCP from Claude Code for code search, navigation, history, and Deep Search." MCP is the connection through which the plugin reaches your Sourcegraph instance, and Deep Search is a Sourcegraph feature that the plugin exposes. The scope is wider than a single project: the listing says you can search, navigate and understand code across all your repositories directly from Claude Code.